**Organization connectors disappeared after deploying `managed-mcp.json`**

An administrator set up connectors in the claude.ai admin console, then deployed `managed-mcp.json` to fix the MCP server set, and the connectors stopped appearing in Claude Code. That is the default behavior: the file hides every claude.ai connector that Claude Code would fetch on its own, organization-configured ones included. Running those connectors next to the file's servers requires one entry in a managed settings source, `"allowAllClaudeAiMcps": true`.